# Moving web domain filters from the Messages API to Claude Managed Agents

Domain filtering on the Messages API server tools and on Claude Managed Agents uses the same two field names. `allowed_domains` lists the only hosts a tool can reach, and `blocked_domains` lists hosts it cannot reach. With the Messages API you set them on the `web_search` or `web_fetch` tool in the request. With Managed Agents you set them on the `web_search` and `web_fetch` entries of the agent toolset. The Messages API feature is available, while Managed Agents is in beta and needs the `managed-agents-2026-04-01` header.

Matching names do not mean that an existing configuration transfers unchanged. Check four things before copying it.

**Count the domains.** A Managed Agents list holds at most 64. Since a domain covers its subdomains, several entries such as `docs.example.com` and `api.example.com` can become a single `example.com`, provided that the broader match is acceptable.

**Remove paths from `web_fetch` lists.** Managed Agents does not accept a path on a `web_fetch` domain, so `example.com/*` becomes `example.com`. A `web_search` domain may still carry a path suffix such as `example.com/blog`, although plain hostnames are preferred.

**Convert non-ASCII names.** The Messages API accepts Unicode entries, though it recommends against them. Managed Agents requires ASCII, so an internationalized domain name has to be written in its `xn--` (Punycode) form.

**Drop three settings.** `max_uses`, `citations`, and `cache_control` are not available on the agent toolset. Besides the domain lists, `enabled`, and `permission_policy`, the web tool entries accept `max_content_tokens` for `web_fetch` and `user_location` for `web_search`.

A list that breaks a format or size rule is rejected with a 400 `invalid_request_error` when you create or update the agent.